Two situations call for one more field when you answer a Claude Messages API response that combines client tool calls (run by your code) with a server tool call still waiting to run. Check first whether the response came with a container; if so, the ID from its `container` field goes back in the follow-up. Then check the waiting block's type; if it is `mcp_tool_use`, repeat the `mcp_servers` value that the previous request used.